SEP-2148, the MCP Contributor Ladder created on 2026-01-15, includes a succession rule for the case in which the Model Context Protocol project has no Lead Maintainers left. The Core Maintainers must then appoint a new Lead Maintainer by majority vote, and they have 30 days to do so. Until that appointment happens, the project operates by a two-thirds vote of the Core Maintainers. The two thresholds differ: majority for choosing the successor, two-thirds for running the project in the interim.